**Migrating hand-configured Claude Tag settings to Terraform**

> Our admins have been tuning Claude in Slack for months. How do we move that to Terraform and lose nothing?

You have two safe routes for a channel or workspace that is already set up in Claude Tag (Claude in Slack). Either import it into Terraform, or spell out every setting you want to retain inside the resource's `settings` object.

Skip both and the first `terraform apply` clears whichever stored settings `settings` doesn't mention. They can't be restored afterwards, and clearing them can switch Claude on or off. Anthropic's provider makes these changes through the Claude Tag API, which is in beta and available only to Claude Enterprise organizations.